**Q: Same prompts, higher token counts after going from Claude Opus 4.6 to Claude Opus 5.6. Is that expected?**

Yes. The tokenizer, which splits text into tokens, differs from the one behind Claude Opus 4.6, 4.5 and 4.1. Identical text can come to as much as about 35 percent more tokens on Claude Opus 5.6.

Leave extra room in three places:

- `max_tokens` (`maxTokens` in Java and PHP, `MaxTokens` in C# and Go)
- triggers for compaction (beta)
- cost estimates

If your application estimates tokens on the client side, compare those numbers with the results from token counting. Claude Opus 5.6 costs less per token than Claude Opus 4.6, 4.5 and 4.1, so a cost estimate should reflect both the lower price and the higher count.